**Does any platform get a narrower version of citations?**

*I've been burned before by features that cover fewer models on one cloud than on another. For Claude citations, is there a platform where the status or model coverage is weaker?*

Not in the listed support, which is identical everywhere the feature is offered. Citations, Claude's references to the exact document passages behind its claims, show the same three values on seven platforms: the API is the Messages API, the status is Available, and the coverage is all models. The seven are:

1. Claude API
2. Amazon Bedrock
3. Amazon Bedrock (bedrock-runtime)
4. Claude Platform on AWS
5. Claude Models on Google Cloud (Anthropic managed)
6. Claude Models on Google Cloud (Google managed)
7. Microsoft Foundry

The difference to plan around is between APIs: citations are not available in Claude Managed Agents.